**Where to give Claude an action in an MCP App**

A developer who wants Claude to perform an action inside an MCP App, such as appending an item to a list the user is looking at, registers a tool in the script that runs the rendered UI. Such a tool is called an app tool, and its availability depends on the organization and the conversation. The rendered UI has a name as well: each single instance of the app's interface displayed in Claude is called a view, so the registration belongs in the view's script.